Claude Code became the primary AI agent across Salesforce's engineering organization by the company's own decision. Anthropic's Salesforce case study, originally published Oct 26 2026, gives the reason for that choice: Claude Code's ability to reason reliably over the company's enormous codebase. The same study says Salesforce rebuilt how it develops software with the tool.